Narrowing an agent's prebuilt abilities in Claude Managed Agents can happen at two levels. The coarser one is choosing which tools exist at all: the file, bash and web tools of `agent_toolset_20260401` can be turned on together, or each can be set individually with `enabled: true` or `enabled: false`. The finer level applies only to the web tools, `web_search` and `web_fetch`. Restricting them by site is done with `allowed_domains` or `blocked_domains`.